Priya looks after Claude for five departments of a state agency, each set up as its own organization. After once nearly saving a change meant for the parks department in the wrong place, she kept a sticky note on her monitor reminding her to double-check where she was before she edited anything.

Priya is a tenant admin in Claude for Government, and her tenant contains all five organizations. Release 2026.09.03.1 improved the Admin Console for tenant admins who manage several organizations: every page began showing which organization or tenant the admin's changes apply to.

Before she saves a setting, Priya can read that indication on the page she is using. If it names the parks organization, her change applies to that organization. If it names the tenant, she is changing things at the tenant level.